**C++/CLI: how do I hand a `String^` to a native function?**

Include `<msclr\marshal_cppstd.h>`, convert the managed string with `msclr::interop::marshal_as`, and pass the result to native code with `.c_str()`. The UI Integration Guide for Zoom Video SDK Windows, in the Zoom plugin of anthropics/knowledge-work-plugins, shows two targets in its string conversion pattern. One is `std::wstring`, and the other is `std::string`, a conversion that the guide labels as UTF-8. In this sample, `m_pNative` is the wrapper's pointer to the native object.

```cpp
#include <msclr\marshal_cppstd.h>

void SetName(String^ name) {
    std::wstring nativeName = msclr::interop::marshal_as<std::wstring>(name);
    m_pNative->setName(nativeName.c_str());
}

void SetNameUtf8(String^ name) {
    std::string nativeName = msclr::interop::marshal_as<std::string>(name);
    m_pNative->setNameUtf8(nativeName.c_str());
}
```